Up to 300k output tokens are possible on nine Claude models, provided that the request goes through the Message Batches API with a beta header. The Opus models covered are Claude Opus 5.5, Claude Opus 5, Claude Opus 4.8, Claude Opus 4.7 and Claude Opus 4.6. Claude Sonnet 5.5, Claude Sonnet 5, Claude Sonnet 4.6 and Claude Haiku 5.5 are covered as well. The header to send is `output-300k-2026-03-24`.